`tool_options` is an addition to `BaseTool` in the Anthropic Ruby SDK's tools support. It arrived in version 1.63.0, released on 2026-08-18, and it covers options for a tool such as `strict` and `cache_control`. The same version also brought additions to files and memory stores, along with updates to skills, files and user profiles.